After Claude Approvals leaves observe mode, where its check normally ends neutral, a pull request can be left without an evaluation. Either of two actions produces one: pushing a commit, or rerunning the check, for example by posting this as a new comment:

```
@claude approvals rerun
```

A passing result can merge the pull request immediately when auto-merge is on. The Claude Approvals check marks this not-yet-evaluated state with the title **Observe mode ended: not evaluated yet**.